**`not_captured` also covers withheld content**

`not_captured` is broader than its wording suggests. As a `provenance.reason` on a `content_unavailable` message (one with empty content) in a Compliance API local session transcript for Claude Enterprise, it says that the turn has no content available. Content withheld from the Compliance API under Anthropic's data-handling policies gets this same reason, including single turns inside a session that was otherwise captured. The value is therefore no proof that a record was never stored.